# Timeline: Pull Request and Slack Features in Claude Code 2.1.20 to 2.1.30

Claude Code is Anthropic's agentic coding tool, and handling git workflows is one of its jobs. These four releases added features around GitHub pull requests (PRs) and around MCP servers such as Slack.

**2.1.20.** The prompt footer received a PR review status indicator. It shows the state of the current branch's PR as a colored dot with a clickable link, and the states it covered were approved, changes requested, pending and draft. The `/commit-push-pr` skill changed in the same release to post PR URLs to Slack channels automatically when configured via MCP tools.

**2.1.23.** Merged pull requests were changed to show a purple status indicator in the prompt footer.

**2.1.27.** Sessions and PRs became connected. Creating a PR via `gh pr create` started linking the session to that PR automatically, and the new `--from-pr` flag made it possible to resume the sessions linked to a given GitHub PR, identified by its number or its URL.

**2.1.30.** Some MCP servers do not support Dynamic Client Registration, and Slack is one example. For those servers, this release added pre-configured OAuth client credentials. The credentials are passed with two flags on the `claude mcp add` command:

- `--client-id`
- `--client-secret`

Across these releases, the footer reports the PR's state, `/commit-push-pr` can send its URL to Slack when configured via MCP tools, and `--from-pr` leads back to the linked session.